Priya builds iOS apps on a MacBook and leaves several Claude Code agents working through the week. Every few days a warning tells her the disk is almost out of space, and she wants something that handles the mess routinely.

MSApps Mac Agent Hygiene, a plugin listed in the Claude marketplace, addresses this problem. Its listing says it keeps a Mac that runs Claude Code agents from filling its disk. It does this with two parts working together: a LaunchAgent, which runs daily, and an MCP server. They clear regenerable caches and remove stale git worktrees that are clean and already pushed.

Priya can get the plugin with the "Add to Claude" button on its marketplace page. Once it is added, a request such as "install the hygiene agent" is one that its mac-agent-hygiene skill is meant to handle.